A developer finds that a plugin marketplace pre-registered by an admin did not clone in Claude Code, and nothing asked for credentials. This is the expected behavior when the machine has no git credentials for the GitHub Enterprise Server instance (a self-hosted GitHub, supported for Team and Enterprise plans). Marketplaces registered through `extraKnownMarketplaces` are cloned with the machine's existing credentials, without prompting. To see why the clone failed, run `/plugin` and open the **Errors** tab.